**Q: One of my MCP tools sometimes returns enormous results. What does Claude Managed Agents do with those? Is the extra text lost?**

Nothing is lost. In Claude Managed Agents, any output from `agent_toolset` or MCP tools that exceeds 100k characters, roughly 25k tokens, is automatically spilled to a file in the sandbox. This behavior dates from May 19, 2026.

What the model receives in place of the full result is a truncated preview together with the path of that file. It can then read the complete content from the file. A 300k-character result from your MCP tool, for example, would land in a sandbox file, with the preview and path going to the model.